A tutoring chat that a student keeps open for a long period and a website-building task that leads to many tool calls share a risk: their history may outgrow the context window. Both patterns, the long-lived multi-turn chat and the task with heavy follow-up work, gain effective context length when older context is summarized. On the Claude Messages API, the beta feature that does this automatically at a token threshold is threshold compaction.